Summarizing a specific blog post, or comparing it with a PDF whitepaper, requires Claude to have the full content of each. On September 10, 2025, the Claude Platform gained a way for Claude to retrieve full content from specified webpages and PDF documents. Released in beta, this feature is the web fetch tool.